**Q: Budgeting a large offline job on Claude Haiku 4.5. What do batching and cache hits save, and where's the official list?**

For Claude Haiku 4.5, the Batch API takes 50% off both input and output. The base prices are $1 per million input tokens and $5 per million output tokens. With prompt caching, a cache read costs $0.10 per million tokens, which is 10% of this model's base input price.

Don't carry that cache figure over to other models, because cache read prices differ by model. Reads cost 5% of base input on Claude Sonnet 5.6 and 2.5% on Claude Fable 5.2, for example. The full Claude price list, with batch discounts and prompt caching rates, is at https://platform.claude.com/docs/en/about-claude/pricing.